# Timeline of one Slack channel in Claude Tag

This sequence follows a channel through the Claude Tag endpoints of Anthropic's beta API.

**Before setup.** A lookup on `GET /v1/organizations/claude_tag/slack_channels` that also passes `slack_channel_id` finds a channel by its Slack identifiers and ignores `limit` and `page`. For a channel that is not set up, `data` is empty.

**After setup.** The same lookup now returns the channel in `data`. Get Slack Channel reads it with its settings:

```
GET /v1/organizations/claude_tag/slack_channels/{id}
```

By default, `settings` shows only what the channel stores, and each null marks a setting that is not set there and is inherited. With `include_inherited=true`, it shows what applies after the settings levels above the channel are counted, or the request fails with 503 when one of those levels could not be read.

**Disabled.** An administrator sets `enabled` to `false` on the channel. That value is one of the channel's own stored settings.

**Removed.** The administrator sends `DELETE` to the same path. The old identifier returns 404 from the moment the request returns. The stored `enabled: false` is deleted with the channel's other settings, so the channel inherits again.

**Possibly set up again.** Claude's next use of the channel can set it up anew, under a new identifier. For this reason removal is not a way to keep Claude out of a Slack channel.